**My agent's sandbox needs a `NOTION_API_KEY`. How do I supply it from Python and confirm where it will be used?**

Add an `environment_variable` credential to a vault, which is the collection of one end user's credentials in Claude Managed Agents (beta). The agent sees only a placeholder, and the real value is substituted on outbound requests. Assuming `vault` already exists:

```python
env_credential = client.beta.vaults.credentials.create(
    vault_id=vault.id,
    display_name="Notion API key for sandbox",
    auth={
        "type": "environment_variable",
        "secret_name": "NOTION_API_KEY",
        "secret_value": "ntn_your-secret-here",
        "networking": {"type": "limited", "allowed_hosts": ["api.notion.com"]},
        "injection_location": {"header": True},
    },
)
if env_credential.auth.type == "environment_variable":
    location = env_credential.auth.injection_location
    print(f"header: {location.header}, body: {location.body}")
```

This prints `header: True, body: False`, read from `env_credential.auth.injection_location`. The session's environment must also allow `api.notion.com` for the request to go through. Self-hosted sandboxes don't support this credential type yet.